On the help desk of an insurance office, Dalia hears from several colleagues that the company's equipment-check page lists no microphone, camera or speaker, although their laptops have all three.

The page relies on the Zoom Probe SDK, and what she is seeing matches a known symptom: `requestMediaDevices` returns empty sets for mic, camera or speaker. The Zoom plugin's troubleshooting guide, "Probe SDK Common Issues", in Anthropic's knowledge-work-plugins repository, names two settings to check that sit outside the page's own code. First, OS-level privacy settings must allow the browser to access devices. Second, browser enterprise policies must not be blocking media device enumeration, which is the listing of available devices.

Dalia therefore opens the operating system's privacy settings on one affected laptop to confirm the browser is allowed, then asks whoever manages the office's browser policies whether any of them blocks device enumeration.